**Q: Mouse in `/config`? Or keyboard only?**

The mouse works there in fullscreen mode. Claude Code 2.1.271 (September 14, 2026) added mouse support to the `/config` panel, the settings list inside Claude Code, and it covered three actions. Turning the wheel scrolled the list of settings. Clicking on a setting's value changed it. Moving the pointer over a row highlighted that row.

The condition to remember is fullscreen mode, since the support was added for the panel in that mode. Note also that the click target for changing a setting was its value. If nothing responds, check that you are in fullscreen and that `claude --version` shows a build that includes 2.1.271.